**Q: A hook of mine defers tool calls, and I don't want them to run when a session is resumed. I put `CLAUDE_CODE_DISABLE_DEFERRED_TOOL_RESUME` in my settings and nothing changed. This is the Claude Agent SDK for TypeScript.**

You have the right variable in the wrong place. Settings can't set `CLAUDE_CODE_DISABLE_DEFERRED_TOOL_RESUME`. It has to be set in the SDK's `env` option, so move it there from your settings.

Version 0.3.328 of the SDK added the variable. When it is set through `env`, it stops both `resume` and `continue` from running a tool call that a hook deferred. Also confirm that your app uses 0.3.328 or newer, since that is the release that introduced it.